**Q: We already have an Amazon Bedrock private offer. My plan is to start on Claude Platform on AWS now, sort out the paperwork later, and have the discount backdated. Will that work?**

No, backdating isn't possible. On Claude Platform on AWS, discounts cannot be applied retroactively to usage that you incur before your private offer is accepted.

Because you hold an existing Amazon Bedrock private offer, contact your Anthropic or AWS account representative before you get started with Claude Platform on AWS, so that your discounts are applied correctly. When you then sign up on the Claude Platform on AWS service page in the AWS Console, it looks up any private offer tied to your account and prompts you to accept it in AWS Marketplace.